**Finding an introduction to context windows and emergent capabilities**

Context windows and emergent capabilities are two concepts that come up when studying large language models (LLMs) such as Claude. A learner looking for a discussion of both, together with an account of how LLMs work and how pre-training and fine-tuning let them learn, can watch one Claude Academy video. It is found in the lesson called "Generative AI fundamentals."